**Someone cleaned up old agents and archived one that our main agent uses as a subagent. Now the scheduled deployment is paused with `agent_archived_error`. What's the way back?**

That matches how Claude Managed Agents (beta, header `managed-agents-2026-04-01`) treats scheduled deployments, which start sessions on a cron schedule. Once a subagent of the deployment's agent is archived, the next trigger records a failed run with `agent_archived_error` and pauses the deployment.

Recovery has three steps, in this order:

1. Update the main agent, removing the archived subagent or replacing it.
2. Update the deployment, passing the same agent ID in `agent`. This moves it to the agent's latest version.
3. Unpause, for example with `client.beta.deployments.unpause(id)` in the Python SDK.

Step 2 is easy to miss. A deployment keeps its agent version even when the agent changes.